Anthropic's Claude Managed Agents comparison of Claude Haiku 5.5 and Claude Haiku 4.5 (October 2026) measures each model as served, not at equal settings. Anthropic set Claude Haiku 5.5's effort to `medium` and sent neither a thinking setting nor an output limit for either model. Whether a request used thinking was therefore left to the settings Managed Agents keeps for each model. The result was uneven: Claude Haiku 5.5 thought in 59% of its requests, compared with 22% for Claude Haiku 4.5.